**Q: Claude gave me a gift list. Is that where it stops, or can it help with the purchasing too?**

It doesn't have to stop at the list. Once Claude has helped you choose gifts, you can use Claude in Chrome for the practical part: buying the items, booking pickup, and coordinating with others.

A full gift-shopping flow looks like this. First, describe each recipient so Claude can suggest ideas that fit them. Next, have Claude search your notes and messages for forgotten hints, which needs the Apple Notes and iMessage extensions in Claude for Desktop on a Mac. Then use web search to find specific products locally. Finally, turn to Claude in Chrome to buy, arrange pickup and coordinate.